Under the claude-code-playground Individual Contributor License Agreement (CLA) v2.2, a contributor reserves all right, title and interest in and to their contributions. The one exception is the license that the agreement grants to Anthropic, PBC and to recipients of software distributed by Anthropic, PBC. Apart from that license, the rights in the contributed work stay with the contributor.